Programmatic Tool Calling (PTC) in the Claude API has Claude write code that calls tools in the code execution environment. Its primary benefit in the Claude Cookbook expense example of November 24, 2025 was context preservation. There, code written by `claude-sonnet-4-6` fetched hundreds of expense line items, parsed the JSON, filtered records by status, summed amounts by category and compared the totals with budget limits. None of the raw expense data or its metadata was sent through the model's context window, which significantly lowered token usage.